The video-sdk skill of the Zoom plugin, a partner-built Claude plugin in Anthropic's knowledge-work-plugins repository, gives this call sequence for a React Native app that uses the Zoom Video SDK:

```text
React Native app
  -> initSdk
  -> addListener(EventType...)
  -> joinSession(joinConfig)
  -> helper operations
  -> leaveSession
  -> cleanup
```

`initSdk` opens the sequence and cleanup closes it. Helper operations, which drive media and features, sit between `joinSession(joinConfig)` and `leaveSession`.